A little over half of domain and social media takedown requests go out automatically, and for paid ads automatic filing covers nearly all requests. A takedown request asks for malicious content or infrastructure to be removed. These proportions describe Doppel, the social engineering defense company, and come from the case study Anthropic published about Doppel's use of Claude.